# Troubleshooting: Claude Tag still reports a host as blocked after you added its domain

**Symptom.** In Claude Tag, where Claude works in Slack, you added a domain entry (a hostname allowed in a bundle, with no credential attached), and Claude still says the host is blocked.

Work through these conditions in this order:

1. **How Claude made the request.** Ask Claude in the thread how it tried to reach the host. In an Anthropic-hosted environment, a page opened with Claude's built-in fetch tool follows the environment's network access setting and ignores domain entries.
2. **Where the bundle applies.** Its **Where it applies** list needs the channel, the channel's workspace, a matching channel group, or **Slack**.
3. **The exact hostname.** `*.example.com` leaves out `example.com`, and `www.example.com` is a different host from `example.com`.
4. **A second host.** A redirect, a CDN or a sign-in host needs allowing too. Claude names the host where it was stopped.
5. **The port.** List it if the service listens on something other than 443.
6. **A competing block.** Search the bundles that apply to the channel for an entry with a **Blocked** badge covering the request.
7. **The method.** A **Read-only** entry doesn't permit `POST`, `PUT`, `PATCH` or `DELETE`.
8. **Time since saving.** Agent Proxy, which forwards the sandbox's requests, picks up a new entry within about a minute, in existing and new threads alike. Wait briefly, then retry in the same thread.
9. **When the bundle arrived.** If the bundle was added to the channel after the thread began, it isn't guaranteed to reach that thread. Open a fresh one.
10. **Channel or DM.** A bundle added to a channel has no effect in DMs.